`AllowClaudePlatformOnAWSCrypto` and `AllowClaudePlatformOnAWSDescribe` are the two statements through which the sample AWS KMS key policy for a customer-managed encryption key (CMEK) on Claude Platform on AWS grants access to `aws-external-anthropic.amazonaws.com`. The first allows `kms:Encrypt`, `kms:Decrypt` and `kms:GenerateDataKey`; the second allows `kms:DescribeKey`. Both set `"Resource": "*"` and include this condition:

```json
"ArnLike": {
  "aws:SourceArn": "arn:aws:aws-external-anthropic:*:<AWS_ACCOUNT_ID>:workspace/*"
}
```

Use only that published principal name, and ignore any name that arrives by email or chat.